Claude Platform's legacy global routing opt-out (US only) maps to a pair of workspace settings: `allowed_inference_geos: ["us"]` and `default_inference_geo: "us"`. The first restricts the workspace to US inference. The second makes `"us"` the fallback when a request omits `inference_geo`. Workspaces of organizations that had opted out were configured with both values automatically. All API requests using keys from those workspaces continue to run on US-based infrastructure, with no code change or other action needed.